A volunteer who maintains a small open-source library wonders whether defending against AI-assisted attacks is a job for large vendors only. Anthropic's cybersecurity solutions page answers that the responsibility is broad. It names defenders "across industries, research, open source, and government" as the people who must act, which places maintainers like this volunteer on the list.

Anthropic sets these defenders two goals on different timescales. The immediate one is to find and fix what is exposed today. The longer one is to build a durable advantage that drives vulnerabilities "ever closer to zero in the future." Anthropic's reason for the urgency is its view that frontier AI models have surpassed all but the most skilled humans at finding and exploiting vulnerabilities, and that these capabilities will reach attackers within months.